**How small a chat client on Managed Agents can be**

Because a Claude Managed Agents session already works as a resumable chat backend, a browser chat built on one needs little code of its own. Three pieces cover it: a single EventSource connected to `/api/stream`, the SDK function `accumulateManagedAgentsEvent` executed browser-side, and a single fold from events to turns that the page can render. Anthropic's road trip planner quickstart, found at `managed-agents/roadtrip-planner` in anthropics/claude-quickstarts, is built this way, with those pieces kept in `src/lib/use-managed-agent-session.ts` and `src/lib/transcript.ts`.